The race pattern in the Model Context Protocol (MCP) proposal SEP-1686 (created 2025-10-20) gives clients graceful degradation. After sending a request with task metadata, the client waits for two things at once: the original response and the `notifications/tasks/created` notification. A server without task support sends no notification, so the original response wins. A server with task support typically delivers the notification first or approximately simultaneously, and polling can begin. SEP-1686 is a historical record of the experimental tasks feature shipped in the `2025-11-25` specification.